`ip_not_in_allowed_range` is an HTTP 403 error code in the Claude API beta reference. It occurs when the organization's IP allowlist is enforced and the request came either from an address outside that list or from an unknown address. Its details are described by `BetaIPNotInAllowedRangeErrorDetails`:

```json
{"error_code": "ip_not_in_allowed_range"}
```